**We noted down version numbers of our Claude Managed Agents agent during testing. Can the configuration behind one of those numbers silently drift when someone edits the agent later?**

No. Every version of an agent is immutable. When an update changes something, such as the system prompt, the platform creates a new version and leaves the existing one as it was. A number you recorded last week still refers to the same configuration.

In the Java SDK (beta namespace), a session can name the exact version it should run:

```java
.agent(BetaManagedAgentsAgentParams.builder()
    .id(agent.id())
    .version(agent.version())
    .build())
```

That fragment belongs on `SessionCreateParams.builder()`. The new version appears for updates that actually change the agent, and the object returned by `client.beta().agents().update(...)` reports the resulting version through `version()`.